Paraphrasing an error, or describing the cloud account without its ID, leaves out part of what Anthropic asks for when a cloud account won't verify or link in the Verification Portal. The complete set is three items: the name of your organization, the account's ID, and the message exactly as shown. This applies equally to AWS accounts, Google Cloud projects, and Azure subscriptions. Send those details to your Anthropic account team, or to Anthropic support if you prefer that route.